**Exercise set: which credential does the Python client pick?**

The Python client for Claude Models on Google Cloud (Anthropic managed) is `AnthropicGoogleCloud`. For each case, predict the outcome before reading the answer.

**Case 1.** A developer has run `gcloud auth application-default login` and passes a Google credentials object as `credentials`.

*Answer:* The object is used. The search order is token provider, then credentials object, then Application Default Credentials (ADC), and the first one found wins. The TypeScript name for this option is `googleAuth`; the Go SDK lacks it.

**Case 2.** Both `token_provider` and `credentials` are passed.

*Answer:* The token provider, a function or token source that returns an access token, ranks first.

**Case 3.** How many times does `get_token` run for 50 requests?

```python
import subprocess
from anthropic import AnthropicGoogleCloud

def get_token():
    return subprocess.check_output(
        ["gcloud", "auth", "application-default", "print-access-token"],
        text=True,
    ).strip()

client = AnthropicGoogleCloud(token_provider=get_token)
```

*Answer:* It runs on every request, so 50 requests start 50 subprocesses. Caching the token and refreshing it are the developer's job, and this function does neither. Only the Go client caches for you: given an `oauth2.TokenSource` in `TokenSource`, it reuses the token until expiry.

**Case 4.** Traffic now passes through a proxy that adds the token. The developer sets `skip_auth` and leaves `token_provider=get_token` in place.

*Answer:* That combination isn't allowed. `skip_auth` makes the client omit the `Authorization` header, and it can't be used alongside a token provider or credentials object. Delete the `token_provider` argument. The same setting is `skipAuth` in TypeScript and PHP, `SkipAuth` in Go and `.auth(Auth::None)` in Rust.